# Troubleshooting: MCP Roots, Sampling or Logging Is Unavailable on a Connection

**Symptom.** A Model Context Protocol (MCP) client or server that relied on `roots/list` (Roots, the client's directory and file guidance), `sampling/createMessage` (Sampling, LLM completions requested through the client) or `logging/setLevel` (Logging) can no longer use it.

**Is deprecation the cause?** Deprecation alone does not explain the loss. SEP-2577, created 2026-04-14, deprecated these features but stated that the deprecation period has no backward compatibility issues: the features work identically and there are no wire-level changes.

**Check the negotiated protocol version.** After removal, access depends on which version the two sides negotiate.

- If the negotiated version is an older one that includes the features, they remain accessible through that version's schema.
- If the negotiated version has removed them, the implementation no longer has access to them.

**Could this version have removed them?** SEP-2577 permitted removal only in specification versions released more than one year after the release of the version that deprecated the features. Such versions MAY remove them entirely. Since that wording allows removal without requiring it, a release date by itself does not settle the matter. The current MCP specification and its changelog are authoritative, while the SEP is a historical record of the accepted design.

**Resolution.** When the negotiated version has dropped the feature, there are two directions. Negotiating an older version that still includes the feature keeps it accessible through that schema. The other direction is to stop using the feature.

**Limit on the first option.** Each version that includes Roots, Sampling and Logging supports them for one year after that version's own release, under the one-year-per-version support policy proposed in a separate SEP. Relying on an older version should be planned around that year.